**Annotated quotations: Shopify's Andrew McNamara on Claude**

Andrew McNamara, Vice-President & Head of Machine Learning at Shopify, is the Shopify voice in Anthropic's customer case study on the company. His remarks cover Sidekick, Shopify's commerce assistant for merchants, and Claude Code, which staff used internally. Sidekick used Claude Sonnet 4.5 when the case study was written.

**"The reasoning capabilities are great and the trade-off between latency and quality is the perfect sweet spot for us."**
This concerns running Claude on Google Cloud for Sidekick. The case study adds that the combination sustains sub-second responses, which natural conversation needs, during multi-step analysis. It also says that Google Cloud's hosting of multiple Anthropic models helps Sidekick stay available 24/7.

**"Merchants are getting huge unlocks from analytics."**
McNamara went on to outline an agentic loop. After a merchant asks, Sidekick can look up certain products, write analytics queries, and use what it finds to write a better or more contextual query.

**"a co-founder"**
This was his label for Sidekick as something merchants can lean on, especially small shops new to commerce, which typically have a single employee. He relayed that merchants say it "feels like a lifeline for small businesses."

**"Claude Code has transformed how we build internal tools at Shopify."**
He attributed its heavy use across the company to direct integration with Shopify's platform for standing up tools. He also said the efficiency gained from these models extended past coding to content creation, email writing and other uses.